**Q: Logging session errors without killing the run**

*Experienced Go dev, new to Claude Managed Agents. My handler currently does `return` when an error event shows up on the stream. A colleague says that's too aggressive. Also, which field has the readable message?*

Your colleague has it right. After an `anthropic.BetaManagedAgentsSessionErrorEvent`, work in the session can stay open, so report the error and keep streaming. The text is in `event.Error.Message`:

```go
switch event := stream.Current().AsAny().(type) {
case anthropic.BetaManagedAgentsSessionErrorEvent:
    fmt.Printf("\n[Error: %s]\n", event.Error.Message)
    // no break out of the loop here
}
```

In the Anthropic Go SDK loop over `client.Beta.Sessions.Events.StreamEvents`, the exits are a terminated event or an idle event whose stop reason is not `requires_action`. Checking `stream.Err()` after the loop remains a separate step.